`[AI-ASSISTED DRAFT — requires review per plugin config supervision step]` is the review label used by the `client-letter` skill in the legal-clinic plugin of Anthropic's anthropics/claude-for-legal repository. It is a note to the student and not part of the letter body. The skill says to place it above the rendered template, or in a header the student deletes before sending, and never inside the fenced letter content. In the skill's words, "If it ends up in the client-facing copy, the skill has failed."